Multiple Google accounts in Claude, meaning more than one connected Gmail, Google Calendar, or Google Drive account, work on claude.ai, in the Claude desktop app, and in the Claude apps for iOS and Android. The capability is in beta, and the plans that include it are Free, Pro, and Max.